When skill-creator runs in Benchmark mode, its results are written to a file inside a timestamp-named directory under `benchmarks/`. That one file collects information about the benchmark, each individual run result, the statistics for each configuration, and the analyzer's observations, under the keys `metadata`, `runs`, `run_summary` and `notes` respectively. The schemas reference of skill-creator, in the anthropics/claude-plugins-official repository, calls the file `benchmark.json` and gives its full location as `benchmarks/<timestamp>/benchmark.json`.